**The version menu for Claude Code group configurations**

The version menu lists earlier saves of a Claude Code group configuration, which is the set of server-managed settings that one group of members receives on an Enterprise plan. It also covers the catch-all, the configuration for members who match no group configuration. An Owner or Primary Owner reaches it on claude.ai under **Organization settings > Claude Code > Managed settings** by opening the configuration and selecting the **Advanced** tab. The menu sits beside `settings.json` and identifies each version by when it was saved and who saved it. A person who has left the organization appears as **Unknown organization member**.